**My installed Cowork skill for pipeline reviews misses something important. Do I need to rebuild it from the beginning?**

No rebuild is needed. To change a skill you've installed in Claude Cowork (the playbook folder that teaches Claude how you want a job done), give Claude the correction and ask it to update the skill. For a pipeline review, you might say:

> Add a step that flags any deal over $100K that slipped two stages — that always matters.

Claude then updates the skill. One step remains on your side: you have to save the skill to keep the change, so don't stop at Claude's edit.